**Projects that a person can't open**

A deleted project, a project outside your organization, and someone else's private project can each be a project that a person is unable to open. If that person runs Claude Code or Cowork for it on their own computer, some of the usage isn't attributed to the project. The Usage and Cost Analytics API, whose project reporting is in beta, puts it in a row that has no project ID.